To show what a monthly profit-and-loss summary should look like when a business owner is the reader, Anthropic wrote one out in full for a sample company, a small direct-to-consumer candle business called Cascade Candle Co. That worked P&L narrative is part of the Small Business plugin in the anthropics/knowledge-work-plugins repository on GitHub. Within the plugin it sits in the month-end-prep skill, at the path `reference/examples/pl-narrative.md`.